"The most actionable finding a sweep can produce" is that the cheapest model tested already hits the ceiling on an eval. The judgement comes from Anthropic's eval-audit-and-sweep skill, which instructs Claude to report that outcome in explicit terms whenever it occurs. The same guidance handles real ties between two configurations: the recommendation declares the tie openly and identifies what breaks it, most often latency or how sensitive the user is to cost.